# Troubleshooting: Claude's Answers Are Incomplete or Overworked

**Applies to:** Claude Chat and Claude Cowork.

**Background:** Effort is the setting that controls how thoroughly Claude works on its own before it answers. With effort raised, Claude thinks for longer, calls more tools and checks more of what it produced, sometimes trying an approach, reviewing it and redoing the failed parts before you see any reply. With effort lowered, it thinks briefly, checks less, takes a more direct route and returns sooner. A mismatch in either direction leaves visible traces in the response.

## Symptom: instructions are missed, or long work stops early

*Likely cause:* too little effort.

*What to do:* Turn effort up and ask again. Then read the new answer against your instructions to see whether it follows them.

## Symptom: responses are longer but no better

*Likely cause:* too much effort. Extra verbosity without a gain in quality is one sign of it. Two others belong to the same cause:

- The scope grows past what you asked for.
- Claude reaches a correct answer, keeps verifying, and talks itself out of it.

*What to do:* Turn effort down and see whether these problems are fixed.

## How to confirm the fix

Effort matches the task when Claude completes it successfully within one or a few turns and you don't need many follow-ups. Waiting time is the second check: the response should take about as long as feels proportional to the task.